The `auto` type of `tool_choice` lets Claude decide whether to use a tool, and it is what Claude API code should send to models that reject forced tool use (`any` and `tool`): Claude Fable 5.1 and 5.2, Claude Mythos 5.1 and 5.2, Claude Opus 5.5 and 5.6, and Claude Sonnet 5.5 and 5.6. The prompt then states the expectation, as in "Use the get_weather tool to answer". A call is not guaranteed under `auto`, so check that one was made and retry if it wasn't.

```json
"tool_choice": {"type": "auto"}
```